**A wildcard resource, narrowed by IDs**

Seeing `"Resource": "*"` in an Anthropic CMEK (customer-managed encryption key) policy on AWS KMS doesn't mean every workspace gets the key. Encrypt and decrypt are allowed under conditions on the organization ID and workspace compartment IDs:

```json
{
  "Sid": "AllowAnthropicCMEKCrypto",
  "Effect": "Allow",
  "Principal": {
    "AWS": "arn:aws:iam::915198916910:role/anthropic-cmek-client-us"
  },
  "Action": ["kms:Encrypt", "kms:Decrypt"],
  "Resource": "*",
  "Condition": {
    "StringEquals": {
      "kms:EncryptionContext:anthropic:org_uuid": ["<ORGANIZATION_UUID>"]
    },
    "StringEqualsIfExists": {
      "kms:EncryptionContext:anthropic:compartment_uuid": ["<COMPARTMENT_UUID>"]
    }
  }
}
```

This is the workspace-limited `AllowAnthropicCMEKCrypto` statement. Keys that protect data already call for one further statement.